A platform engineer wants her containerized agent to work unattended with permission checks skipped, but the command-line tool refuses to start that way while the container runs under the administrator account. The CLAUDE.md of riv2025-long-horizon-coding-agent-demo, an archived agent built on the Claude Agent SDK, records this pitfall: `bypassPermissions` requires a non-root user.

The reason it gives is that the Claude CLI refuses the flag `--dangerously-skip-permissions` when it is running as root. The demo handles this in its Dockerfile, which creates a non-root user named `agent` with UID 1000. An engineer who changes that image needs to keep the CLI running as a non-root user for `bypassPermissions` to work. The repository's README also asks anyone adapting the code to review the IAM policies, command allowlist and test-verification gates before deploying to accounts with real workloads or data.